A sports-statistics startup has a rule against shipping features that are still in beta, and it hasn't settled on which cloud will host its match-recap generator. The developer wants to tune how many tokens Claude spends per recap without tying the product to one provider.

The effort parameter does that tuning, trading thoroughness for token efficiency, and it has stable status on each platform that offers it:

- Claude API
- Amazon Bedrock
- Amazon Bedrock (bedrock-runtime)
- Claude Platform on AWS
- Claude Models on Google Cloud (Anthropic managed)
- Claude Models on Google Cloud (Google managed)
- Microsoft Foundry

With the Messages API, the level is set in `output_config.effort` on the request. Effort is also eligible for ZDR (zero data retention), with restrictions that apply to Covered Models.